# Handoff contracts in Claude for Manufacturing

Claude for Manufacturing is a plugin of twelve skills for plant work, published in the GitHub repository anthropics/claude-plugins-official as a reference implementation that is not actively maintained. Its skills are linked into numbered chains, in which the output of one skill becomes the input of another. The files under `shared/contracts/` govern those links. Each file is a handoff contract: a definition of the shape that one skill emits and another consumes.

The contracts README opens with its premise: "A chain is not its steps. It is the joins between them, and the joins are where the wrong answers live." Three design choices follow.

The first concerns ownership. A contract belongs to neither the producing skill nor the consuming skill, and exists as its own artifact. The reason given is that a contract owned by its producer drifts toward whatever the producer found convenient, and the consumer learns about the drift in production.

The second concerns order. According to the README, all twelve skills are now built and both sides of every listed contract exist. Each contract was nonetheless written first, on purpose, because defining a handoff after both sides are built means one of them is wrong.

The third is the first of the rules that every contract follows: no transformation step sits between the two skills. The producer emits exactly what the consumer reads. When a translation layer appears, it is treated as evidence that one of the two skills has the wrong shape, and the repair is made in that skill, not in a converter. The README notes that this rule is stated for the downtime record specifically and holds for every contract.